**Troubleshooting: a file that Claude just created seems to have vanished**

*Situation.* An application offers Claude the bash tool through the Claude API with `tools=[{"type": "bash_20250124", "name": "bash"}]`. Claude requests three commands in turn, and the last one cannot find its file:

```python
commands = [
    "cd /tmp",
    "echo 'Hello' > test.txt",
    "cat test.txt",
]
```

*What to check.* Session state for this tool lives on the client side, so look at how your application runs commands. If they do not share one shell, the working directory and environment variables do not carry from one call to the next.

*Fix.* Keep a single persistent bash session. With it, the shell is still in `/tmp` when `cat test.txt` runs.

*If a command still fails.* Pass the failure to Claude rather than hiding it. Reply in a `user` message with a `tool_result` block, the block that answers Claude's `tool_use` request, and mark it with `is_error`:

```json
{
  "role": "user",
  "content": [
    {
      "type": "tool_result",
      "tool_use_id": "toolu_01A09q90qw90lq917835lq9",
      "content": "bash: /root/sensitive-file: Permission denied",
      "is_error": true
    }
  ]
}
```

Only `content` and `tool_use_id` change from case to case. Three typical messages are:

| Failure | `content` |
| --- | --- |
| Permissions | `bash: /root/sensitive-file: Permission denied` |
| Command doesn't exist | `bash: nonexistentcommand: command not found` |
| Command ran too long | `Error: command did not finish within 30 seconds` |